Two administrators at a university lab each plan to create an access group called "Engineering" in their Anthropic organization, and one assumes that the second attempt will be rejected as a duplicate. That assumption is wrong. In the Anthropic Terraform provider, which is in public beta, the `anthropic_beta_rbac_group` resource manages an RBAC (role-based access control) Group and has exactly one required argument: `name`, a String holding the group's name. Uniqueness of that name is not enforced.

```terraform
resource "anthropic_beta_rbac_group" "example_beta_rbac_group" {
  name = "Engineering"
}
```

Because the name carries no uniqueness guarantee, the administrators can't rely on it to block a repeat. If they want distinct names, they have to agree on them between themselves. Each group also has a read-only `id` attribute, the ID of the RBAC Group.